**Q: Does Anthropic's Bio-Research plugin have anything for when an scvi-tools model misbehaves? I'm new to it and don't know where to look.**

Yes. The Bio-Research plugin lives in Anthropic's GitHub repository anthropics/knowledge-work-plugins, and its scvi-tools skill ships a troubleshooting reference at `bio-research/skills/scvi-tools/references/troubleshooting.md`. Among its topics are training issues, namely NaN loss, failure to converge and overfitting. It also handles batch integration issues: batches that don't mix, over-correction that erases biological signal, and one batch dominating clusters. A further part addresses problems specific to individual models, with entries for scANVI (poor label transfer), totalVI (noisy protein signal), PeakVI (poor clustering), MultiVI (different cell counts between modalities) and DestVI (poor deconvolution). Each entry pairs a symptom with Python code for the suggested fixes.